A developer maintains a warehouse inventory agent in an organization already set up for zero data retention. He'd like the fast model to get occasional guidance from a stronger one and wonders whether that extra consultation is stored afterward.

The advisor tool on Claude Platform lets an executor model, which does the task, consult an advisor model mid-generation. It is in beta on select models and is eligible for zero data retention. On `/v1/messages`, the advisor's output comes back in the API response, and nothing is stored server-side after the response.

Restrictions apply to Covered Models such as Claude Opus 5.6, which require 30-day data retention unless the organization qualifies to use them with zero data retention. That holds for the advisor role too. If his organization doesn't qualify, he can name `claude-opus-5-5` in the `advisor_20260301` tool, since Claude Opus 5.5 isn't a Covered Model.